**Haiku 5.5 output volume per task**

Haiku 5.5 emits tokens quickly but can use many more of them for the same job, so its speed per token doesn't always produce a faster task. In the Claude Cookbook's latency eval of November 2, 2026, with all models at medium effort on the Claude API, Haiku 5.5 wrote 2,492 output tokens per task. Sonnet 5.5 wrote 870 and Opus 5.5 wrote 856. A smaller Claude model is faster at generating tokens without necessarily being more efficient.